**Running Claude Sonnet 5 with no thinking at all**

To get responses without any thinking from Claude Sonnet 5, a request has to say so explicitly:

```text
thinking: {type: "disabled"}
```

Simply omitting the field was enough on Claude Sonnet 4.6, where such requests ran without thinking. That no longer holds on Claude Sonnet 5, because a request with no `thinking` field uses the model's default mode, adaptive thinking.